Devin's automated review of his company's log shipper produced a long report, and the security engineer stopped reading early. Most entries were null-pointer crashes and failed assertions.

The Claude Cookbook's vulnerability detection agent, written with the Claude Agent SDK for Python and run on `claude-opus-4-7`, targets this problem in its prompt. The most important part of its find prompt, the instructions for the bug-searching step, is a quality-tier rubric. The rubric names the crash classes to submit (heap or stack overflow, use-after-free, controlled-address write) and the ones that are only signposts to keep reading past.

Without such a rubric, LLM vulnerability hunters report every null-pointer dereference and failed assertion they can find. Those are real crashes but almost never exploitable. Devin should add the tiers to the prompt he passes to `query()`; that one block accounts for most of the difference between a report an engineer acts on and one they ignore.